In the old server values file, `server.resources.limits.memory` is the first thing to set when redeploying an earlier self-hosted Claude Managed Agents release on Kubernetes. It should match the limit the server runs with now, which is `6Gi` unless someone changed it. The old chart's own limit is 4 GiB, and under that limit any session with a thread larger than 512 MiB ends permanently.